**Every paid Claude plan just has the five-hour cap, right? I'm on Max and thinking about Ultra.**

That picture is incomplete. Most paid Claude plans carry two usage limits: a session limit that resets every five hours, and a weekly limit that resets once a week. Ultra differs: it has a weekly limit, but verified Ultra accounts have no five-hour limit. There's also a third limit that applies to both the plan you have and the one you're considering. Max and Ultra each include a separate weekly limit for Fable, which likewise resets once a week.